**Proxy, server, or credential failures when loading the cloud-session policy**

An HTTP 403 from a proxy, a server error, and credentials the API turns down can each make Claude Code's organization policy request fail. If that happens on a shell command that starts, resumes, or messages a cloud session, with `--teleport` or `--cloud` for example, the output states which failure occurred. Fix it, perhaps by inspecting the proxy or unsetting the credential mentioned, and run the command again. From v2.1.296, all of these messages begin with `Cloud sessions aren't available:`.